DejaVu Sans for body text, paired with DejaVu Sans Bold for headers, is the type choice of a theme-factory theme intended for cutting-edge technology presentations. That theme is Tech Innovation, which Anthropic includes in the theme-factory skill of its anthropics/skills GitHub repository. A slide following it would carry its header in the bold weight and its paragraphs in DejaVu Sans.